Vybit Notifications is a Claude marketplace plugin that sends push notifications with personalized sounds via the Vybit platform, and its tool list includes entries for sounds and for logs. The two sound tools are `sounds_list` and `sound_get`. The four log tools are `logs_list`, `log_get`, `vybit_logs` and `subscription_logs`, where "vybit" is the platform's word for a notification endpoint.